**Who is Perspective AI meant for?**

Perspective AI's Claude marketplace listing says it is built for teams at tech and subscription companies, and it names four functions: customer success, product, sales and marketing. The need it describes is knowing why customers subscribe, stay or cancel. It also states a time expectation, saying these teams want the answer "in days rather than a quarter." Perspective AI gathers those answers through AI-moderated customer interviews, which Claude can design, launch and analyze through the connector.